`docker buildx build` with `--push` produces the three images for self-hosted Claude Managed Agents on Kubernetes. Set `PLATFORM` to your nodes' architecture and `TAG` to the release's version, the part of the archive's name after the `v`, because both Helm charts expect that tag.

```bash
REGISTRY=us-docker.pkg.dev/my-project/cma
TAG=1.2.3
PLATFORM=linux/amd64

docker buildx build --platform "$PLATFORM" -f kubernetes/server/Dockerfile -t "$REGISTRY/cma-server-image:$TAG" --push .
docker buildx build --platform "$PLATFORM" -f kubernetes/dispatcher/Dockerfile -t "$REGISTRY/cma-dispatcher:$TAG" --push .
docker buildx build --platform "$PLATFORM" -t "$REGISTRY/cma-sandbox:$TAG" --push kubernetes/sandbox
```

Run these from the release archive's top directory, with your own registry.